Aiko tests software on a company Windows laptop that reaches the internet only through the office proxy. She wants Claude Code and is using the PowerShell that came with Windows.

That built-in version is Windows PowerShell 5.1, and it adds a step. The Claude Code install script downloads through the proxy configured on the Windows **Settings > Network & internet > Proxy** page, so Aiko makes sure her proxy is entered there as well as in environment variables.

After that she opens a new PowerShell window, sets both proxy variables, and runs the installer:

```powershell
$env:HTTP_PROXY = 'http://proxy.example.com:8080'
$env:HTTPS_PROXY = 'http://proxy.example.com:8080'
irm https://claude.ai/install.ps1 | iex
```

The address shown is a placeholder. Aiko substitutes her company's proxy URL, which her IT team or her browser's proxy settings can provide.